Both `ToolError` and a plain `Error` report a failure to the model when thrown from `run`, the function that executes a tool in the Anthropic TypeScript SDK's beta tool helpers. `ToolError` must be given a string or text blocks, since the Claude API rejects an error result with any other content. A plain `Error` has its message converted to a text content block. Inside the `run` function of a screenshot tool, where `result` holds the outcome of the capture, either line signals the failure:

```typescript
throw new ToolError(`Failed to load page: ${result.error}`);
// or
throw new Error(`Failed to load page: ${result.error}`);
```